Getting a picture rather than dimmed `alt` text from a Claude Code mod inside tmux depends partly on how tmux itself is configured. With Claude Code v2.1.310 or later and tmux 3.3 or later, two tmux options still have to be switched `on` before the mod's `Image` element draws: `allow-passthrough` and `focus-events`. The value `all` is accepted for `allow-passthrough` too, but that alternative applies when the terminal around tmux is kitty or Ghostty.